**Sorting leftover search matches after an `anthropic` 1.x upgrade: an annotated example**

A Python project has been moved from `anthropic` 0.x to 1.x, and its maintainer repeats the text searches that first located the code to change. Four matches remain. Each one needs either a fix or a written reason for staying.

```python
import httpx                                                   # weather_client.py
result = client.messages.parse(..., output_format=Order)       # orders.py
client.beta.messages.create(..., output_format={"type": "json_schema", "schema": Order.model_json_schema()})  # legacy.py
client.with_options(default_headers={"X-Job": b"export"})      # jobs.py
```

**`weather_client.py` stays.** The SDK's HTTP layer moved to `httpx2`, but this module uses `httpx` for a different service and exchanges no objects with the SDK. Unrelated `httpx` use is a legitimate leftover.

**`orders.py` stays.** Passing a model class as `output_format=` to a helper such as `messages.parse` is valid on 1.x. Matches on `Raw*` names can be harmless in the same way.

**`legacy.py` changes.** This is `create`, not a helper, and the schema belongs in `output_config={"format": {"type": "json_schema", "schema": Order.model_json_schema()}}`.

**`jobs.py` changes.** A `bytes` header value raises an error on 1.x. The maintainer applies `.decode()`, giving `b"export".decode()`.

A text search is only one check, so two more follow. `python -m compileall -q <scope>`, with the upgraded directory as the scope, has to pass. The maintainer then runs the project's type checker with 1.x installed, which is worthwhile because almost any overlooked call site surfaces there as a type error.